# Accept or reject? A matching drill for Claude API federation rules

In Workload Identity Federation, a workload trades a JWT from its identity provider for an Anthropic access token. A federation rule (`fdrl_...`) lists the match conditions that the JWT has to satisfy. Assume each signature below is valid, and decide the outcome before reading the verdict.

**Case 1.** The rule's `subject_prefix` is `system:serviceaccount:prod:worker`. The JWT's subject is `system:serviceaccount:prod:worker-2`.
*Reject.* Despite its name, `subject_prefix` is an exact match when it has no trailing `*`.

**Case 2.** The value is changed to `system:serviceaccount:prod:worker*`, and the same JWT arrives.
*Accept.* The trailing `*` turns the matcher into a prefix match.

**Case 3.** The rule from case 2 also sets an exact `audience`, and the JWT carries a different audience.
*Reject.* Every configured matcher must pass, so a matching subject does not make up for a failing audience.

**Case 4.** An issuer has rules A and B. The exchange request names rule A, and the JWT satisfies only rule B.
*Reject.* Anthropic evaluates the rule whose ID the client specified. It does not look through the issuer's other rules for one that fits.

**Case 5.** An engineer drafts a rule whose only matcher is `audience`.
*The draft is incomplete.* A rule needs at least one of `subject_prefix`, `claims`, or `condition`, and `audience` can accompany them without counting toward that minimum.

**Case 6.** A rule has no `subject_prefix`, only a `condition`, which evaluates to true for the JWT.
*Accept.* A `condition` is a Common Expression Language (CEL) expression for complex logic, and it meets the minimum alone. So does `claims`, a map of exact claim values.